How many signatures a checkpoint of the beta Access Transparency transparency log needs depends on where it came from. One you stored on a past run passes with a single valid signature, as long as that key was signing when you saved it. One fresh from the Compliance API needs valid signatures from all required keys. To locate a given key's signature, consider the lines named for your origin and decode them. The remainder of the matching line is verified with `public_key`, and the match itself is 4 leading bytes equal to `key_hash`.